**I thought every git checkout has `origin/HEAD`. Why does Claude Code's `/security-review` work on my laptop clone but fail in our CI checkout?**

Not every checkout has it. `origin/HEAD` is the local ref that records the `origin` remote's default branch, and `/security-review` diffs your branch against it. Git creates the ref only when the remote advertises a default branch and your fetch refspec covers that branch. A full `git clone` of a remote with commits meets both conditions.

The ref is missing in these setups:

* A single-branch or CI checkout, which fetches too narrow a refspec
* A remote whose server-side HEAD points at a branch nobody pushed
* A repository with no `origin` remote, or one you never fetched

Your CI checkout fits the first case.